**Q: Where do I enter an API key for a Claude Science plugin's site before I start working?**

Use the credentials area of Claude's settings:

1. Open **Settings > Capabilities** and select **Manage** next to **Credentials**.
2. Find the site, select **Add key** next to it, paste your key, and select **Save key**.

This stores your own key for a site that one of your Claude Science plugins uses, so it's already there when Claude needs it. If you're on a Team or Enterprise plan, an Owner must first turn on the **API keys for plugins** toggle in **Organization settings > Capabilities** and allow the site there if it's still waiting to be allowed.